Cleaning retired models out of a Claude API codebase takes three replacement IDs, chosen by family. Where the old code used Claude Haiku 3 or 3.5, the suggestion is `claude-haiku-5-5` (Claude Haiku 5.5). Claude Sonnet 3.5, 3.7 and 4 give way to `claude-sonnet-5-6` (Claude Sonnet 5.6). For Claude Opus 4 and 4.1, the suggested model is `claude-opus-5-6` (Claude Opus 5.6).